**What is the Claude Compliance API actually for?**

*Question:* New to this. I keep seeing "Compliance API" mentioned for Claude. Who would use it, and why?

*Answer:* It serves organizations that want to oversee Claude usage with tooling of their own. The three intended uses are monitoring, auditing, and meeting compliance requirements. To support that, the Claude Compliance API lets your code retrieve activity feed events, chat data, and file content from across your Claude deployments, which you then work with in your own tools. If that describes your team, check eligibility first: it is offered to Enterprise plan organizations and to Claude Platform customers in Claude chats. Organizations on Anthropic's dedicated government deployments, Claude for Government among them, use a separate Compliance API.